**I assumed a Claude Managed Agents session is throwaway: mount files, run, and nothing is kept afterward. So it qualifies for ZDR, right?**

It doesn't. Claude Managed Agents, which is in beta under the `managed-agents-2026-04-01` header, is not eligible for zero data retention (ZDR). Sessions, the place where your files get mounted, are stateful resources. A session's transcript persists until you delete it, so finishing a run does not clear it.

One exception exists: self-hosted Managed Agents under Legacy ZDR. Any setup outside that combination should be treated as not ZDR-eligible, and removing a transcript is an action that you take yourself.